**Q: I tried passing `systemPrompt` in my Python agent, copying a TypeScript snippet that hints at tool categories. What's the Python equivalent?**

The Python Claude Agent SDK spells the option `system_prompt`, and it goes on `ClaudeAgentOptions` as a dictionary:

```python
from claude_agent_sdk import ClaudeAgentOptions

options = ClaudeAgentOptions(
    system_prompt={
        "type": "preset",
        "preset": "claude_code",
        "append": "You can search for tools to interact with Slack, GitHub, and Jira.",
    }
)
```

Hand the object to `query()` with `options=options`. The `append` text is added to the `claude_code` preset's prompt and doesn't overwrite it. Its purpose is to help tool search, the feature that loads tool definitions only when the agent looks for them: listing Slack, GitHub and Jira tells the agent what kinds of tools it can search for. The camelCase `systemPrompt` is the TypeScript name.